A program manager at a government agency is preparing for Specialized Access in Anthropic's Cyber Verification Program. Her agency's systems are already authorized and audited every year, and she would rather not prove device controls, staff vetting and breach handling a second time.

The Government Entities provision of the Cyber Verification Program Security Requirements fits her case. A FISMA Authority to Operate with an annual independent Inspector General assessment against NIST SP 800-53, or an equivalent national scheme, satisfies three Specialized Access requirements:

- Managed Devices and Malware Protection
- Background Checks
- Incident Procedure

If her agency holds that authorization with the annual assessment, she can treat those three as met. The provision stops there: all other requirements continue to apply, so items such as phishing-resistant multi-factor authentication, single sign-on and network egress limits remain on her checklist.